**Vectors from a shell script, with no Python installed**

A shell script that must turn two strings into embedding vectors needs one HTTP request with two headers and a small JSON body. One header declares JSON content; the other presents a MongoDB Atlas model API key after the word `Bearer`.

```bash
curl https://ai.mongodb.com/v1/embeddings \
  -H "Content-Type: application/json" \
  -H "Authorization: Bearer $VOYAGE_API_KEY" \
  -d '{"input": ["Trail map for the north loop", "Campsite booking rules"], "model": "voyage-4", "input_type": "document"}'
```

The service answering is the Atlas Embedding and Reranking API, which serves Voyage AI's `voyage-4` model. If the Atlas key is scoped to a geography, the request belongs at that geography's endpoint.